# Three Things `cold-start-interview` Confirms Before Recording

The `cold-start-interview` skill sets up Anthropic's `legal-clinic` plugin for a law school clinic and writes the clinic's configuration to a CLAUDE.md file. Three kinds of information get checked or confirmed along the way, each by a different method.

| | Legal facts the user states | Connector status | Claude account tier |
|---|---|---|---|
| What it covers | Rule citations, statute numbers, case names, deadlines, thresholds, jurisdictions, registration numbers | Whether an integration responds | Which tier the clinic is on and what its terms say about client data |
| Method | Claude sanity-checks the fact, where it can, before writing it | Claude makes a simple test call, such as a list or search | The clinic confirms the answer |
| Result | A conflict is raised and tagged `[premise flagged — verify]` | A report of ✓, ⚪ or ✗ | The answer is documented in the plugin config |

For legal facts, a conflict can be with Claude's own understanding or with something the user pasted, and Claude is to ask which version goes in the profile. The skill's stated reason is that an error written into CLAUDE.md carries into every future output, which makes setup one of the highest-leverage moments in the product for catching it.

For connectors, the skill separates *available*, meaning listed in `.mcp.json`, from *connected*, meaning actually responding. A ✓ follows only a successful response and never configuration alone. A ⚪ means "configured but not verified" and carries a one-line how-to. A ✗ means not found, and the report names the manual fallback and how to connect.

The account tier matters because, as the skill puts it, Team, Enterprise, Work, Education and individual accounts have different guarantees about retention, use for training and subprocessor handling.